**A valid new model that the API still rejects**

A supported model ID can produce a 400 error on an agent update when the agent consults a second model that doesn't go with it. Only valid pairs are accepted, judged by the state after the update. Changing the agent's model alone would leave an invalid pair, so the second model has to change in the same request. In Claude Managed Agents (beta), that second model is the agent's advisor.